**I'm a 1L and someone mentioned Anthropic has a tool for briefing cases. What is it, and how do I start it?**

That is the case-brief skill in the law-student plugin, part of Anthropic's GitHub repository anthropics/claude-for-legal. You invoke it as `/law-student:case-brief` and give it a case name, a citation or the pasted text of the case. It is meant for requests such as "brief [case]", "what's the holding in" or "case brief", and for when you simply paste a case. The skill treats a case brief as a tool for remembering what a case does, so it helps you build one in the format you will actually use in your outline.